**Q: Claude API: endpoints for creating and listing service accounts?**

Both live at `/v1/organizations/service_accounts` in the Claude API beta reference. Create Service Account uses `POST`, and List Service Accounts uses `GET`.

```
POST /v1/organizations/service_accounts
GET  /v1/organizations/service_accounts
```

Plan your credentials before calling either one. Each needs an OAuth access token with the `org:admin` scope rather than an Admin API key, since Admin API keys are not accepted here. You can obtain the token by running `ant auth login --scope org:admin`, or it can come from a workload identity federation rule. The requirement applies to the list call just as it does to the create call.